Anthropic-managed storage never serves as a backup destination for Sealed Safety Data, the encrypted prompts, responses, and model reasoning in Enterprise Frontier Safeguards (EFS, in beta). When a write to your Amazon S3 or Google Cloud Storage bucket fails, Anthropic retries it, but only for a limited time, and then deletes data that hasn't reached the bucket. For that reason, tell your Anthropic account team the moment you notice the failure.